Kenji, a site reliability engineer, runs his company's proxy as a pod in a cluster. The upgrade notes a coworker passed him are full of `sudo` and `systemctl` commands, and he wonders whether to open a shell in the pod and try them.

Those commands are for a proxy on a VM. In Kubernetes, Claude Code's self-hosted Agent Proxy is updated by rolling out a new proxy image that contains the new Claude Code, then waiting for the rollout. This works because each Claude Code version pins one proxy version, so the Claude Code in the image determines which proxy version runs.

Kenji should update every copy of the proxy before he updates its runners. If his secrets file has an `identity:` entry, he limits its cloud access first, since a newer proxy can allow cloud calls that the current one refuses.